**How does the Swift package know which request fields a Claude model supports?**

*Claude models don't all take the same options. Do I need my own per-model checks in Claude for Foundation Models?*

Not when you use a built-in constant. Claude for Foundation Models, the beta Swift package that plugs Claude into Apple's Foundation Models framework, represents each model as a `ClaudeModel` value. That value declares what the model accepts: sampling parameters, effort levels, adaptive thinking, structured output and image input. The package consults those declarations to decide which fields go into a request. This matters because a field the model rejects produces a hard error. Compiled-in constants such as `.sonnet5` and `.opus5_5` already have the correct capabilities attached.